**Understanding colleagues with assessment-based coaching in Claude**

People who want to understand how they work alongside their colleagues can get personality insights inside a Claude conversation through an integration in the Claude marketplace. Its maker says that real assessment results, rather than generic advice, form the basis of the coaching. That integration is Cloverleaf, which carries the personality insights held in a user's Cloverleaf account into Claude.